**Account setting for a platform-held EFS bucket on Amazon Bedrock**

The account setting for an Enterprise Frontier Safeguards (EFS) bucket is the choice of AWS account in which the S3 bucket is created. It matters when the platform, the company serving Claude to its end customers through Amazon Bedrock, holds the bucket itself. In that case the platform should use the AWS account that makes the requests. A bucket in any other account can receive transcripts that leave out the platform's system prompt and tool definitions.